# Worked example: continuing a Claude Desktop cloud session in the terminal

Priya uses the Code tab of the Claude Desktop app, which is where Claude Code runs in that app. She has been working in a cloud session, one that runs in the cloud and not on her laptop, and she wants to open it in the Claude Code CLI. When she tries, she sees "Branch doesn't exist yet."

The explanation is that a cloud session can create a Git branch that the local machine doesn't have. Her session created one, and her laptop has no copy of it.

Priya returns to the session in the Code tab, clicks the branch name, and selects **Copy branch name**. Suppose the copied name is `fix-login-redirect`. The commands she needs follow the pattern `git fetch origin <branch-name>` and then `git checkout <branch-name>`, so in her terminal she runs:

```bash
git fetch origin fix-login-redirect
git checkout fix-login-redirect
```

After the fetch and the checkout, the branch from the cloud session exists on her machine.

Had these steps failed, Priya would have reported the problem. A report about the Claude Desktop app should contain four things: the desktop app version, the operating system, the exact error message, and relevant logs. For the error message she would quote "Branch doesn't exist yet" word for word, along with any error that the Git commands printed.